Moving a live Claude Enterprise MCP tunnel behind an HTTP forward proxy without cutting it off depends on your network team. They hold the direct route to Anthropic open while you run the tunnel client's `doctor` command, and they close it only after that check passes. That request is specific to a stack that's already running. For any install, running or new, and whichever proxy is in use, the team also leaves the connection unlimited in duration and in size and applies the required forward proxy settings.